Payment history, credit utilization, credit age, credit mix, new credit inquiries, and total accounts are among the key factors affecting a credit score that a user can see broken down through a plugin for Claude. The description comes from the Claude marketplace listing for Intuit Credit Karma, which says the plugin provides this breakdown of a user's credit score factors.